A bootcamp instructor clones a workshop folder expecting to find a finished specification and a set of mockups to show his class. He opens the first two folders and finds only a prompt file in each.

Nothing is missing. In Anthropic's How We Claude Code workshop (anthropics/cwc-workshops, folder `how-we-claude-code/`), phases 1 and 2 ship as prompts only. Each of the folders `phase-1-exploration/` and `phase-2-planning/` contains a file named `PROMPT.MD`, and users run those prompts themselves to reproduce the product spec and the design explorations. For his class, that means running the phase 1 prompt to get the spec and the phase 2 prompt to get the designs. Phase 3, in `phase-3-verify/`, is different: it is the fully built artifact, a React app that he can install and run directly.